Priya handles software spending at an architecture firm and keeps a spreadsheet of when each paid Claude plan began and how many seats were bought. She fills it in by asking colleagues what they remember, and their answers disagree.

Anthropic's Compliance API keeps this record. Its activity feed, `GET /v1/compliance/activities`, lists events for the authenticated tenant, and a `subscription_started` activity is recorded when a new Team or Enterprise subscription is created.

```
GET /v1/compliance/activities?activity_types[]=subscription_started
```

Three fields match her columns. `plan_type` is the type of subscription started, such as team or enterprise, `seat_count` is the number of seats purchased, and `billing_interval` holds the billing interval. All three are optional and nullable, so her import script has to accept an activity in which any of them is missing or null.